Can code change which domains are allowed or blocked in a Claude Tag Bundle, the named set of access that Claude uses in Slack? It can. Domains are one of the parts open to programmatic change, along with the Bundle's GitHub repositories, the plugins it loads, its credentials for outside services, and its instructions for Claude. The interface for these edits is the Claude Tag API, which is in beta and which only Claude Enterprise organizations can use.